If billed tokens exceed what a cost dashboard recorded for long Claude conversations, check whether automatic summarization was on. Under the threshold compaction beta of the Messages API, generating the summary is a separate sampling step that affects both billing and rate limits, and the top-level input and output counts exclude it. A dashboard fed only by `usage.input_tokens` and `usage.output_tokens` misses that step. Aggregate over all entries of `usage.iterations` instead.